**The API's 30-second reading rule**

The Claude for Government API ends a long response when the client stops reading it for 30 seconds. Release 2026.11.04.1 made this change. A client that receives long responses therefore has to keep reading them and avoid a pause of that length if it wants the full response.